In Claude Code's Code Review, some agents look for issues in a pull request, other agents verify them, and a last step writes up the review. The finding and verifying agents work from the default review guidance plus the repository's own review instructions. The writing step checks those instructions before deciding severity and producing the summary. The repository's review instructions come from its `REVIEW.md` file.